**Q: Where does the time saving from lower effort actually come from on the Claude API?**

It comes from fewer tokens. The model writes output tokens one at a time, and a lower effort level makes it spend fewer of them, so each call ends sooner. The rate at which tokens are written, the output speed, stays about where it was. The price of the saving is some capability, which is why the change needs a run on your eval. In an agent loop there is a second effect: the effort level usually changes the number of calls too. A per-call saving therefore doesn't translate directly into a per-task saving, so time whole tasks.